Finding judges, experts, parties and attorneys in U.S. state trial court data is the subject of four Claude plugin tools: `Search-search_judges`, `Search-search_experts`, `Search-search_parties` and `Search-search_attorneys`. A fifth, `Search-get_judge_profile`, also concerns judges. Two further tools share the same `Search-` prefix, namely `Search-get_specialties` and `Search-get_matter_types`. These seven names appear in the Search group of Trellis, the Claude marketplace plugin for trial court litigators.